**HTTPS handshakes that fail in a sandboxed Windows command**

When `winget`, `dotnet restore`, NuGet, cargo, `System32\curl.exe`, or PowerShell's `Invoke-RestMethod` or `Invoke-WebRequest` cannot finish an HTTPS handshake under Anthropic Sandbox Runtime (srt) on Windows (alpha), the only remedy is to run the tool outside the sandbox. The same holds for .NET `HttpClient`, git configured with `http.sslBackend=schannel`, and programs built on WinHTTP or WinINet. Sandboxed processes run under a restricted token, and Windows gives no TLS credentials to such a token. What these tools share is the operating system's TLS stack, Schannel, which cargo reaches through its bundled libcurl.